**Where do I import `approve()` from? I see it in Python code for Claude Managed Agents but can't find it in the `anthropic` package.**

There is nothing to import, because you write `approve()` yourself. It holds your decision on a tool call that paused for approval, and its return value selects the `result` of the `user.tool_confirmation` event:

```python
client.beta.sessions.events.send(
    session_id=session.id,
    events=[{
        "type": "user.tool_confirmation",
        "tool_use_id": event.id,
        "result": "allow" if approve(event) else "deny",
    }],
)
```

The function can ask a person or apply a rule of your own. It should deny when nobody is watching the run. If your loop runs on the async client beside the session tool runner, keep `approve()` from blocking by using `asyncio.to_thread`.